**Decision guide: will a second workspace solve this problem?**

Adding a workspace to a Claude Platform organization creates a new boundary for some resources and leaves others unchanged. Match the goal to one of the cases below.

**You want one team's uploads and jobs kept away from another's.** A second workspace does this. Files API files, Message Batches from the Batch API, and Skills from the Skills API belong to the workspace where they were created, and only requests running in that workspace reach them.

**You want two services to reuse one cached prompt.** Keep them together. On the Claude API and some cloud platforms, each workspace has isolated prompt caches, so a service moved to a new workspace stops sharing the old workspace's cache.

**You've reached the MCP tunnel cap and need another tunnel.** A new workspace adds no room. Every tunnel is created in a particular workspace, yet the ceiling of 10 active tunnels is counted over the entire organization. Six active tunnels in one workspace leave four for all the others combined.

**You want a shorter tunnel list for each team.** A second workspace helps here. The **MCP tunnels** list in the Claude Console displays only the current workspace's tunnels, and so does the MCP server picker for Claude Managed Agents.

**You want developers to run their own tunnels in the Console.** Workspace layout doesn't grant that. Managing tunnels in the Console depends on the organization role: it requires admin, and organization developers can look at tunnels without changing them.

**You want to manage tunnels with the new workspace's API key.** No API key does this. Tunnel management uses an access token with `workspace:manage_tunnels`, which is obtained through Workload Identity Federation.